A two-person team making a greenhouse-monitoring product clicked through tunnel creation in the Claude Console, saw a domain assigned, and expected Claude to reach their sensor MCP server. No request ever arrives.

Creating an MCP tunnel (research preview on Claude Platform) establishes no connectivity. Traffic flows only after the tunnel stack, the software that runs inside your own network, is up and has dialed in with the tunnel token. A CA certificate must also be registered on the tunnel.

There are two ways to deploy the stack. Docker Compose runs it on a single host, which suits this team's one server. Helm runs it on a Kubernetes cluster. Either route supports both credential flows: programmatic access, where the stack fetches the token through the Tunnels API and registers a CA certificate automatically, and the manual flow, where you supply the token and server certificate as secrets yourself.